**Adding new Notion blocks versus editing existing ones**

Someone adding new content to a Notion page through the API has to say what kind of block each element is and supply a payload under a key of the same name. A new paragraph is sent as `{"type": "paragraph", "paragraph": {"rich_text": [...]}}`. Editing a block that already exists follows the opposite rule: the kind is left out of the request. The field that is required on append and omitted on update is `type`, as Anthropic's notion-api skill in the claude-tag-plugins repository explains.